Platform lead Oluwaseun put permission rules, hooks and a plugin list into the settings files of a shared repository, hoping that teammates would inherit everything by attaching it to their sessions. They report that the plugin entries seem to register while the rules and hooks do nothing.

For a directory added with `--add-dir`, Claude Code reads just two keys from `.claude/settings.json` and `.claude/settings.local.json`: `enabledPlugins` and `extraKnownMarketplaces`. Every other key in those files, including permission rules and hooks, stays unloaded. Even the two supported keys are not guaranteed, because Claude Code skips them in some cases, so a plugin can be enabled in the added directory and still not load.

Oluwaseun can keep the two plugin keys in the shared repository. For the rest, teammates can use their user-level `~/.claude/settings.json` or start Claude Code from the directory that holds the wanted `.claude/` configuration.